`client.beta.messages.create` with `betas=["context-management-2025-06-27"]` is the Anthropic Python SDK call that enables context editing, a beta feature. The method sits under the client's `beta` property, and `betas` is the field for beta headers. Apart from that field, the request carries the ordinary `model`, `max_tokens` and `messages` arguments, here with the model `claude-opus-5-6`.

```python
from anthropic import Anthropic

client = Anthropic()

response = client.beta.messages.create(
    model="claude-opus-5-6",
    max_tokens=1024,
    messages=[{"role": "user", "content": "Hello, Claude"}],
    betas=["context-management-2025-06-27"],
)
```